**Server tools plus Claude token counting: all rejected, or are there exceptions?**

One exception exists: the advisor tool. Claude's token counting endpoint, `messages/count_tokens`, accepts a request that includes it, while every other server tool (web search, web fetch, code execution and tool search among them) produces an `invalid_request_error`. The advisor case has a limit you should plan around. The returned count covers only the executor's first sampling call, so it does not describe anything beyond that call. For the tokens a request with server tools actually used, check the `usage` object in the Messages API response. Client tools, the ones you define yourself, are supported by token counting as well.